**It's our bucket, so I figured we could tighten the policy and add a cleanup rule after deploying the EFS stack. Any problem with that?**

Yes, both edits are off limits. After you deploy Anthropic's Enterprise Frontier Safeguards (EFS) CloudFormation stack, leave the bucket configuration, the bucket policy, the KMS key's policy, the IAM roles and their policies untouched. The single permitted change is setting `ReviewExpiryDays`, the parameter that controls when review files expire.

Lifecycle rules are checked too. If the bucket is missing one of the required rules, or has an added expiry rule such as your cleanup rule, it fails "Test setup" in the Claude Console or one of the later checks.